Reconciliation breaks when a single Tres Finance inventory rule, the kind of ERP rule that sets `inventory_account`, covers several asset classes. For that reason the default is one asset class per inventory rule, and the only exception is an explicit client request backed by a clear reason. Related assets with too little volume to justify a rule of their own drop to the default catch-all rule. The warning and the policy both come from `tres-erp-rule-suggestions`, the ERP rule mapping skill in the TRES Finance plugin for Claude Code.